A general counsel has five minutes before a meeting and wants to know how far the privacy policy has drifted from practice this week. She asks where in the weekly report to look.

The report comes from the policy-monitor skill of the privacy-legal plugin, in the GitHub repository anthropics/claude-for-legal. Its template is titled "Privacy Policy Monitor — Sweep Report", and the totals sit at the top:

```markdown
**Date:** [date]
**Outputs scanned:** [N files] | **New since last sweep:** [N files]
**Gaps found:** [N] REQUIRED | [N] ADVISABLE
```

REQUIRED means the policy is contradicted or has no coverage of processing that is occurring; ADVISABLE means it is silent but not in conflict. Four sections follow in order: REQUIRED updates, ADVISABLE updates, No action needed, and Next steps. She reads the counts now and the sections afterward.